**Q: The accessibility-review skill in Anthropic's Design plugin only kicks in if I type its slash command, right?**

No. Besides the `/accessibility-review` command, the skill's description names phrases that trigger it: "audit accessibility", "check a11y" and "is this accessible?". The description also names a situation. The skill is meant to apply when a design is being reviewed before handoff for color contrast, keyboard navigation, touch target size or screen reader behavior. A request such as "is this accessible?" about a mockup, or a pre-handoff review of its touch targets, therefore matches the stated triggers for the skill's WCAG 2.1 AA audit. The skill lives in Anthropic's knowledge-work-plugins repository on GitHub.